# Worked example: a status question with gaps in coverage

This hypothetical case follows the instructions that the `source-management` skill of Anthropic's Enterprise Search plugin gives Claude. A user asks, "What's the status of the API redesign?" Chat, email and cloud storage are connected as MCP sources, meaning tools reached through MCP servers. The project tracker is not connected.

**Ranking.** The wording marks a status query. For this type the skill puts the task tracker (`~~project tracker`) first as the authoritative status, followed by chat, cloud storage, email and wiki. With only three sources connected here, the order becomes chat, cloud storage, email.

**A limit appears.** Suppose the email search returns an HTTP 429 response. The skill lists that code as a typical sign of rate limiting, together with throttled or delayed responses and errors mentioning "rate limit", "too many requests" or "quota exceeded".

**The response.** The skill rules out an immediate retry and calls for continuing with chat and cloud storage. The user gets a note built on this template:

```
Note: [Source] is temporarily rate limited. Results below are from
[other sources]. You can retry in a few minutes to include [source].
```

Had this been a digest interrupted mid-scan, the instructions would also require noting which time range was covered before the limit.

**The missing tracker.** If the user then asks about the project tracker, the skill supplies three steps: open MCP settings, add that tool's MCP server configuration, and authenticate when prompted. Future searches include it automatically. More generally, when few or no sources are connected, Claude is told to list the connected ones and suggest adding more, since more sources give more complete results.